**Any evidence Sett's Claude-made ads actually performed for a studio?**

Anthropic's case study on Sett reported results for one game studio. At that studio, 90% of ad spend was driven by Sett-generated ads powered by Claude. The two leading ad concepts commanded about a quarter of all spend and drove the highest return on ad spend. These figures describe a single customer out of the nearly 50 studios Sett serves. Sett builds playable ads, which are interactive mini-games used to acquire users for mobile games, and its architecture used Opus 4.5 as the core model.